# Decision guide: acting on an MCP server's status in the Claude Agent SDK

Each Agent SDK query opens with a `system` message of subtype `init`, in which Claude Code reports a `status` for every MCP (Model Context Protocol) server. Five values are possible: `"pending"`, `"connected"`, `"failed"`, `"needs-auth"` and `"disabled"`. The guidance below holds for both the TypeScript and Python SDKs.

**Why do some servers already show "connected" at init?** For servers passed in `options.mcpServers`, Claude Code waits for connections before the first turn and emits the init message after that wait. A server that connected in time is listed as `"connected"`.

**What should the application do with each reading?**

| Reading | Response |
|---|---|
| `"connected"` at init | Proceed, keeping in mind that a remote server's status can change later. |
| `"pending"` at init | Check again later, since this is not a failure on its own. |
| `"failed"` or `"needs-auth"` at init | Treat the server as one that won't be usable. |
| `"failed"` on a remote server that was reconnecting | Five reconnection attempts failed. Wait or retry manually. |
| `"needs-auth"` on a remote server that was reconnecting | Five attempts failed and the server needs authorizing again. |

**Should you wait or retry?** Waiting can be enough when the server uses HTTP or SSE and the error was transient. Claude Code continues to retry such a server in the background, so `"failed"` can turn into `"connected"` without any action from the application. When you want to start an attempt yourself, the manual retry is `reconnectMcpServer()` in the TypeScript SDK and `ClaudeSDKClient.reconnect_mcp_server()` in the Python SDK. Read the current status with `mcpServerStatus()` in TypeScript or `ClaudeSDKClient.get_mcp_status()` in Python.